**Checking an agent's skills before building an MCP App**

After installing the skill for building MCP Apps (the Model Context Protocol's interactive UI applications), a single question to the AI coding agent tells you whether the install worked. Type "What skills do you have access to?" and read through the skills that come back. A successful installation of the MCP Apps skill shows up in that answer under the name `create-mcp-app`.